Reusing a schema from an OpenAPI description can bring along keywords that JSON Schema doesn't include. Sent to Claude Fable 5.2, another model at version 5.5 or lower, or Claude Mythos Preview, most of them are accepted. Sent to a model later than Claude 5.5, they produce an error instead. Structured outputs calls these nonstandard keywords, OpenAPI's `nullable` being a typical one, and their acceptance on the earlier models is not something to rely on.